**`tool_addition` restores a withdrawn wait tool**

A `tool_addition` block adds the async wait tool back in the Claude Messages API after a `tool_removal` block withdrew it. Put the block in a `system` message at the end of `messages`, after the last `user` message:

```json
{
  "role": "system",
  "content": [
    {
      "type": "tool_addition",
      "tool": { "type": "tool_reference", "name": "wait" }
    }
  ]
}
```

On a message thread, send the block in the continue request that sends the result. Without a thread, keep this message in `messages` on later requests too.